# Lecture notes: schemas meet server-side fallback

Structured outputs set a format for Claude's response. Server-side fallback, a Claude API beta, retries a request on other models after a safety classifier refuses. Using them together raises four questions.

**1. Does validation guarantee that every entry can run?** Not fully. With a `fallbacks` list, the API validates the request against each named model before anything runs, and the request must be valid as a direct request to each after settings resolve. That is where forced tool use, async tools, and `system` message support are required of all listed models. A schema can still be accepted even though the API can't enforce it on a fallback model.

**2. What happens then?** Picture entries A, B, and C, where the schema is unenforceable on B. If the requested model and A both refuse, neither B nor C gets an attempt, and the refusal is returned. A separate rule ends a list early as well: a refusal in a category excluded from server-side fallback is returned at once, whichever model produced it.

**3. Does the fallback model get the format?** Yes, unless its entry clears it, and the way to clear it depends on the beta.

| Beta | Entry that clears the format |
| --- | --- |
| `server-side-fallback-2026-07-01` | `null` for `output_config` or for `format` |
| `server-side-fallback-2026-06-01` | `output_config` with no `format` |

Under the newer beta, this entry runs with no format (`MODEL_ID` is a placeholder):

```json
{ "model": "MODEL_ID", "output_config": { "format": null } }
```

**4. Which text should the parser read?** The last `text` block. When a refusal arrives partway through a stream, unfinished JSON can sit ahead of the `fallback` block.